A QA lead knows that the test folder of an old warehouse application holds a very large binary file, and expects it to swamp the picture of how big each part of the system is. The Code Modernization plugin's live progress pane (early access, for Claude Code) guards against that. A single file counts for at most 400 KB, so a binary in a test folder does not become the system's bulk. The unit of size depends on where the pane got its information. Where the map produced by `/code-modernization:modernize-map` gave sizes, they are lines. Where the units were read off the directory tree instead, sizes are bytes of source. The lead should check which case applies before comparing figures.